**Q: All I need is for Claude to run a shell command or two and write a file. What's the simplest code execution version that covers that?**

Use `code_execution_20250825`. It is the baseline among the three current versions of the Claude API's code execution tool, it supports Bash commands and file operations, and it behaves the same way on every supported model. Here it is in the Python SDK:

```python
client = anthropic.Anthropic()

response = client.messages.create(
    model="claude-opus-5-6",
    max_tokens=4096,
    messages=[{"role": "user", "content": "Write the first 20 primes to a file."}],
    tools=[{"type": "code_execution_20250825", "name": "code_execution"}],
)
```

You only need `code_execution_20260120` or later when you want programmatic tool calling (sandboxed code calling your other tools) or REPL state persistence. For plain commands and files, the baseline version is enough.